The prebuilt self-hosted workers for Claude Managed Agents (beta), meaning the `ant` CLI worker and the SDK workers, keep executable permissions intact when they unpack a skill. A skill can contain executables that the agent runs directly, and the skill bundle records the permissions for those files. During extraction the workers preserve what the bundle recorded. That handling comes from the workers, so anyone who downloads skills with their own code must set the executable permissions themselves.